Kenji, a C++ developer working on a desktop conferencing kiosk, sees his log report a failure each time a Zoom SDK call returns 0, yet the kiosk behaves correctly. His handler treats 0 as the error case.

That assumption is backwards. The known-limitations reference in the Zoom plugin, a partner-built plugin in Anthropic's knowledge-work-plugins repository, warns that in Zoom SDKs the enum value 0 often represents success, not failure. Its Meeting SDK example reads:

```cpp
// Example: Meeting SDK
SDKERR_SUCCESS = 0  // This is success!
SDKERR_UNKNOWN = 1  // This is an error
```

The reference says "often," not always, so the fix is to check the SDK's enum values instead of guessing what a number means. Kenji rewrites his handler to compare results against `SDKERR_SUCCESS` and stops treating a bare 0 as an error.